Some prompts need careful reasoning and others need almost none, and a PHP service that handles both kinds can leave that call to the model. On Opus 4.6+, Sonnet 4.6+ and Fable / Mythos 5/5.1/5.2, Claude can work out on the fly when to think and for how long. The recommended extended thinking mode for those models does this. Its name is adaptive thinking, and the Anthropic PHP SDK requests it through `$client->messages->create(...)`.

```php
$message = $client->messages->create(
    model: 'claude-opus-4-8',
    maxTokens: 16000,
    thinking: ['type' => 'adaptive'],
    messages: [['role' => 'user', 'content' => $userQuestion]],
);
```